Enabling eager input streaming for a calendar tool run by the Claude API Go SDK's streaming tool runner (beta) means supplying a second description of that tool. Its name, description and schema are taken from `Name()`, `Description()` and `InputSchema()` and placed, together with the `EagerInputStreaming` field, in a `BetaToolParam` added to the `Tools` of the `BetaMessageNewParams` request. Input checking then belongs in the calendar tool's handler, as the runner does not compare the input with the schema.